No build step stands between the files and their use: markdown and JSON are the formats involved, and everything is kept as plain files in directories. Adjusting an agent means editing a markdown file such as `agents/<slug>.md`, and changing data providers means editing a JSON file, `.mcp.json`. This file-based design describes all of Claude for Financial Services, the Anthropic repository published on GitHub as anthropics/financial-services.